**Anthropic.Bedrock 0.5.0: claude-opus-4-7 and more**

Anthropic.Bedrock 0.5.0, a release of the Anthropic C# SDK's Amazon Bedrock package dated 2026-04-16, added three API items. These were the model `claude-opus-4-7`, token budgets and `user_profiles`. It arrived two days after version 0.4.0 (2026-04-14) and one week before version 0.6.0 (2026-04-23).